**`os.killpg` in the bash tool's Python timeout handler**

`os.killpg` sends a signal to a whole process group. In the Python timeout example for the Claude API bash tool, that group is the session's shell plus every process the command started:

```python
except concurrent.futures.TimeoutError:
    # The group is the shell and every process the command started
    os.killpg(session.process.pid, signal.SIGKILL)
    session.restart()
```

Here `session` is the application's persistent bash session object and `session.process` is its shell. The `SIGKILL` stops the hung command and everything it launched. The very next line, `session.restart()`, replaces the killed session with a new one.